A developer who wants to evaluate the K-12 teacher skills, or adapt the evaluation framework to a different use case, will find that material in the `evals/` directory of the anthropics/k12-teacher-skills repository. One who is after the main skill content, packaged as a plugin, or the teacher-focused third-party MCP servers that users can choose to enable, should open the `plugin/` directory instead.